Every Friday a construction project coordinator spends the afternoon writing progress reports and trying to remember which items are stuck or at risk. Asana AI includes a feature for this called Smart status, which is powered by Claude. Anthropic's customer story on Asana says Smart status automatically drafts status updates that identify risks, roadblocks and open questions. It works across projects, portfolios and goals, so the drafts are not limited to a single project. The story lists automated status updates among the Claude capabilities in Asana AI that keep teams aligned and accountable, and like the other AI features, Smart status is integrated into Asana's interface.